**What a host needs before the TypeScript Agent SDK can sandbox commands**

Command sandboxing in the TypeScript Agent SDK (`@anthropic-ai/claude-agent-sdk`) relies on the environment where the agent runs. The first condition is that the platform supports the sandbox. The second applies to Linux, where supporting tools must also be present. When you prepare a Linux host for an agent whose `query()` options include `sandbox: { enabled: true }`, the tools to account for include `bubblewrap` and `socat`.